Tomás maintains the shared development environment for a game studio's tools team. His colleagues complain that each rebuild wipes their Claude Code login and settings. In a dev container, the fix is a named volume mounted at `~/.claude`, plus the `CLAUDE_CONFIG_DIR` environment variable set to the same path. The variable makes Claude Code write `.claude.json` inside the volume, so that file survives along with the directory.

His container's `remoteUser` is `node`, so he adds this to `devcontainer.json`:

```json
"mounts": [
  "source=claude-code-config,target=/home/node/.claude,type=volume"
],
"containerEnv": {
  "CLAUDE_CONFIG_DIR": "/home/node/.claude"
}
```

A container with a different `remoteUser` needs `/home/node` replaced with that user's home directory. If the file already has a `containerEnv` object, Tomás adds `CLAUDE_CONFIG_DIR` to it and does not create a second one.